Every plugin from Diego's internal catalog refreshes itself in Claude Code except one. Diego maintains the catalog, has confirmed that auto-update is on for it, and has waited well past ten minutes after his first message. The deployment plugin still sits at last month's version while its neighbors moved on.

The place to look is that plugin's entry in the marketplace, the catalog that lists each plugin and its source. Claude Code's plugin auto-update skips any plugin whose marketplace entry declares a `headersHelper` command. The skip applies to the individual plugin, so it holds even though the marketplace has auto-update on and the other plugins from it are updated.

Diego finds `headersHelper` on the deployment plugin's entry, which accounts for the difference. Changing the auto-update toggle under `/plugin` **Marketplaces** would not bring this plugin into the background pass.